`ending_at` is the parameter to adjust when you want stable results from Claude Platform's Usage and Cost Analytics API (beta). Data typically lands within 4 hours but can take as long as 24. Every response reports `data_refreshed_at`, the point where complete data stops, so setting `ending_at` at or before a value seen in an earlier response keeps the range within complete data. Even closed months remain open to revision. For amounts actually billed, use the invoice.